**Field reference: three mismatches that raise no error on Claude 5.5 and earlier**

A successful structured outputs request is not proof that every value matches expectations. Structured outputs constrain Claude's JSON to a schema, yet on Claude Mythos Preview and models numbered 5.5 or lower (Claude Fable 5.2, for instance) three kinds of mismatch pass silently.

| Schema feature | What can come back | Signal from the API |
| --- | --- | --- |
| String `enum` or `const` | The value with different capitalization | No error, no special `stop_reason` |
| Optional property listed ahead of a required one | An object without that property | The request succeeds |
| `"$ref": "#"` outside `$defs` and `definitions` | An empty or invalid value | No error |

**Capitalization.** The drift usually hits the first letter of a word that follows a space. An enum entry `"Conversation topic 3"` can be returned as `"Conversation Topic 3"`. JSON outputs and strict tool use (`strict: true` on a tool) are both affected.

**Skipped properties.** These models write properties in the schema's listed order, whether required or optional, and cannot return to one they have passed. With an optional `notes` placed before required `name` and `email`, an output that begins at `name` leaves `notes` out even when the input contains notes.

**Root references.** `"$ref": "#"` points back at the root schema. The API accepts it outside `$defs` and `definitions`, but the model cannot nest a value at that position.

Watching for the `schema_enforcement_failed` stop reason does not catch any of the three, because Claude 5.5 and earlier models don't return it. Detection has to happen in application code that inspects the parsed values.